"Does a system built for AI agents have anything to do with my order-tracking backend?" asks a developer at a shipping firm after reading about Datadog's Temper, a kernel that verifies agent-written specifications and deploys the systems they describe. Sesh Nalla, VP of engineering at Datadog, said the surprise was that Temper started to feel more general than agent infrastructure.

His reasoning: "A lot of software, if you squint, is just control logic around database APIs: state, policies around mutation, lifecycle transitions, integrations with external systems." He said Temper could be universal in the sense that it can be applied to any software with that shape.

The developer can check her backend against those four items. If it mostly tracks state, governs who may change records, moves them through stages, and calls outside systems, it has the shape Nalla described.